A biotech company's reporting page lumps all conversations from staff computers into one total. Managers want separate counts for coding, research, browser and desktop assistant work, and the developer has been guessing the category from the transcript text.

Guessing is unnecessary. The Compliance API local session endpoints (`/v1/compliance/apps/sessions/local`), available to Claude Enterprise organizations, identify the product in each response through `product_surface`. Four values cover these products on the user's machine:

- `cowork` means Cowork in Claude Desktop.
- `claude_code` means Claude Code in the terminal, in Claude Desktop, or in an IDE extension.
- `claude_science` means the Claude Science desktop app.
- `claude_in_chrome` means the classic side panel and scheduled shortcuts of Claude in Chrome.

The developer groups sessions by that field. Cowork and Claude Code coverage is stable, while Claude Science and Claude in Chrome coverage is in beta.